**Clever idea or bad idea: take the `tiktoken` number, add 20%, and call that my Claude token count? Most of my inputs are source files and Japanese support tickets.**

Bad idea, and your inputs are exactly the cases where it breaks. The roughly 15-20% undercount that OpenAI's `tiktoken` shows against Claude applies to typical text. On code and on non-English input it undercounts Claude tokens by much more than that, so a 20% markup won't cover source files or Japanese tickets.

Get the real number from the Claude API's `count_tokens` endpoint (`POST /v1/messages/count_tokens`). Send each file or ticket as message content together with the model ID you'll use for inference, such as `claude-opus-5-6`, and read `input_tokens` from the response.